# Troubleshooting the Claude Cookbook latency recipe

These entries cover the Python notebook "Multi-agent teams under latency pressure and budgets" (September 18, 2026), which shows a lead Claude agent and its helpers a shared clock line such as `[elapsed 252s]`.

**Runs are slow, yet no errors appear.** Suspect rate limits. The lead and up to four helpers make five agents calling the Claude API simultaneously. On a lower tier the SDK retries automatically, and those retries surface as extra wall-clock time, not as failures. The recipe needs headroom on your limits.

**The clock has a different effect after a model switch.** This is expected. Latency incentives are a newly emerging steering method, the notebook's default is `claude-fable-5-1`, and testing on Claude Opus 5 and earlier models is incomplete. Check which values the environment supplies:

```python
MODEL = os.environ.get("COOKBOOK_MODEL", "claude-fable-5-1")
EFFORT = os.environ.get("COOKBOOK_EFFORT", "xhigh")
USER_ID = os.environ.get("COOKBOOK_USER_ID")
```

The model setting covers all agents, lead and helpers alike. Valid effort levels are `low`, `medium`, `high`, `xhigh` and `max`. The user ID is optional and, when set, goes out as `metadata.user_id`.

**A new helper's first turn shows a large elapsed time.** Nothing is wrong. The task has a single clock object that all agents reference, so the time shown is the team's. A helper created about three minutes in starts at `[elapsed 182s]`, not 0s. Under a 600-second latency budget (a limit displayed beside the elapsed time) it sees `[elapsed 182s / 600s]`. A late helper that starts at 0s is not reading the team's clock.

**Progress output is too frequent or unwanted.** The constant `PROGRESS_EVERY = 30` is the number of seconds between progress lines. Raise it for fewer lines, or set it to `None` to print none.